**Worked Example: A Casual Request and Two Readers**

This example applies the brand-voice-enforcement skill from Tribe AI's Brand Voice plugin for Claude Cowork. In that skill, voice means the brand's fixed personality, while tone means the adjustable settings of formality, energy and technical depth. Suppose the brand's guidelines list five voice attributes: Confident, Approachable, Direct, Data-driven and Innovative. These come from the skill's illustrative table, and real enforcement uses the table in the user's own guidelines.

**Step 1: The user asks for a cold outreach email.** Pushing all five attributes to full strength would be a mistake under the skill's guidance, since each sentence doesn't have to display every trait. Two or three should lead, chosen for the content type. The skill's own cold outreach example activates Confident, Direct and Approachable.

**Step 2: The user says, "Make it casual."** The skill warns against reading this as permission to alter the voice. It directs Claude to change the tone instead, by bringing formality down and energy up. The brand remains confident, direct and approachable, because its personality doesn't shift with the request.

**Step 3: The user wants one version for a CTO and another for a VP of Sales.** Ignoring the audience is on the skill's list of mistakes. It notes that one brand voice can sound very different to a CTO than to a VP of Sales, and it names tone flexes, the adjustments to formality, energy and technical depth, as what handles that difference. Both versions therefore share one voice, and the tone settings are chosen for each reader.